**Denied once, or blocked from requests?**

Turning down a member's connector request and blocking a connector from requests are separate actions in Claude Enterprise, yet the Activity Feed gives both the same label. Whether a key or an owner denied the request, or a block was set, the entry is `admin_connector_request_resolved` with `decision` `dismissed`. To see which connectors the organization has blocked, call `GET /v1/organizations/connector_request_blocks` with the header `anthropic-beta: ce-connectors-2026-09-16`. That endpoint is part of the Admin API's Connectors API, a beta that excludes organizations with HIPAA readiness enabled.